The dependency-map prompt in the Claude Code Migration Kit acknowledges the price of verifying the map with two reviewers in separate contexts, stating that "Two contexts cost double and are the point." Its justification is the kit's own experience: the catches in its dogfood map and inventory came from adversarial review, not from first drafts. The prompt cites RUN-NOTES as the record of this.